**No validation rule is needed between the two token numbers**

A wrapper library for the Claude Messages API does not need to check that its loop-wide token allowance exceeds its per-request cap, or the reverse. A 128,000-token loop allowance with a 64,000-token request cap is acceptable, and so is the opposite pairing. One number spans all requests of an agentic loop and the other applies to one request at a time, which makes them independent. They are `task_budget` (beta, header `task-budgets-2026-03-13`) and `max_tokens`, respectively.